**Q: I'd be working on the Anthropic Terraform provider as part of my job. I assume my own reply to the CLA bot covers my company too?**

Don't count on that. Replying to the CLA bot's comment on your first pull request is how you, as a contributor, sign Anthropic's Contributor License Agreement. The provider's CONTRIBUTING.md treats employers separately: if you contribute on behalf of your employer, and your employer may have rights in the contribution, the employer should sign the Corporate CLA. To arrange it, contact opensource-cla@anthropic.com. Since you are doing this work as part of your job, check whether your company may hold rights in it.